**"Be conservative" and "don't nitpick" in Claude Sonnet 5 review prompts**

Phrases like "be conservative," "don't nitpick," and "only report high-severity issues" set a bar for what a code reviewer should mention. Claude Sonnet 5 might honor that bar more faithfully than earlier models did. Its investigation can be just as thorough, and it can identify the bugs, yet it might leave out findings that it determines fall below the stated threshold. The visible result is fewer investigations converted into reported findings, most noticeably for bugs of lower severity.